**Domain-restricted sharing versus the EFS setup file's IAM grants**

Domain-restricted sharing is a Google Cloud policy under which IAM grants can go only to members of your own organization. Organizations created on or after May 3, 2024 have it by default. The setup file for customer-owned storage in Enterprise Frontier Safeguards (EFS, beta) grants access to Anthropic, so you have to allow the required accounts first. Otherwise the apply halts with an error such as "One or more users named in the policy do not belong to a permitted customer."